**CCSS strand detection in `k12-lesson-differentiation`**

Strand detection is an English Language Arts step in the `k12-lesson-differentiation` skill from anthropics/k12-teacher-skills. The Common Core (CCSS) ELA standards are divided into five strands: Reading Literature (RL), Reading Informational (RI), Writing (W), Speaking and Listening (SL), and Language (L). The skill directs Claude to work out which strand a standard belongs to before it calls the Learning Commons Knowledge Graph. The strand shapes how the tiered versions of the lesson are structured; a below-tier scaffold for a writing standard, for example, looks different from one for a reading standard.